**I've pointed plenty of apps at SMTP port 465, so I did the same for self-hosted Claude Managed Agents. The server died at startup. Is this a firewall problem?**

The port value itself is the cause. A self-hosted Claude Managed Agents server talks to its SMTP server only with STARTTLS, and it doesn't start when `mail.port` (`CMA_MAIL__PORT`) is set to `465`.

Remove the `port` line to fall back to the default of `587`, or set a different port on which your SMTP server offers STARTTLS. The SMTP server also needs a certificate that your server trusts. Restart once the setting is fixed. On Docker Compose, that is:

```bash
docker compose up -d --force-recreate cma-server
```

Then check that `docker compose ps cma-server` shows `healthy`.